Passing a cosign signature check doesn't show that a Claude Enterprise MCP tunnel release is the current one, since an earlier release that was signed passes too. An engineer who copies a digest out of the registry could verify it cleanly and still hold an older build. For that reason the chart version and the three `sha256:` digests (chart, gateway, client) are taken from the MCP tunnel releases page. The same version and digests then fill the placeholders during verification and in later deployment commands.